**How should I scope a job for `claude --cloud`?**

Give it clear boundaries, so that Claude doesn't need guidance partway through. Running `claude --cloud` from your terminal starts a Claude Code cloud session, which runs on cloud infrastructure instead of your machine. The workflow is asynchronous: you assign the task, Claude works independently, and you come back to review a pull request. Large tasks are fine when their edges are defined. One well-bounded example is updating `CHANGELOG.md` with all changes on the main branch since the v2.3.0 tag, sorted into Added, Changed, Fixed, and Removed sections, with the commit hash for each entry. The same advice applies to cloud sessions started from Claude Desktop, claude.ai/code, or Claude Mobile.